**Subagent and main-loop MCP frames brought into line**

Before version 0.3.232 of the Claude Agent SDK for TypeScript, an MCP tool result carrying `_meta` looked different depending on where it ran: main-loop frames held an object, while subagent `tool_result` frames held a bare value. Release 0.3.232 made the subagent frames emit the same object as the main loop. The field concerned is `tool_use_result`.

```ts
tool_use_result: { content, _meta }
```